# Where Claude Tag access applies: the four scopes

Claude Tag runs Claude inside Slack channels, where each thread gets its own session in an isolated sandbox. An admin gives Claude access to outside systems, such as connector credentials for service accounts, either item by item or through a bundle, which groups items so that they are applied together. A channel session can use only access applied in one of four places.

1. **The channel itself.** Access added on the channel's page, or a bundle applied to the channel, reaches that channel. On a public channel it reaches anyone who joins, and it can also carry over to public code channels started from it. A code channel is a Slack channel dedicated to one piece of work.
2. **The channel's workspace.** Access added on the workspace's page, or a bundle applied to the workspace, reaches all of that workspace's channels.
3. **All of Slack.** Access added on the **Slack** page, or a bundle applied there, reaches every channel of every paired workspace.
4. **A channel rule.** An Owner applies a bundle to a channel name pattern, and it reaches each matching channel in all of Slack or in one workspace, including channels created or renamed later.

Slack Connect channels shared with another company are an exception: credentials inherited from the workspace or the **Slack** page don't reach them.

Access applied elsewhere in the organization is invisible to the session, and no request from its sandbox can carry a credential that doesn't apply to its channel.

A bundle is therefore not a boundary in itself. Finance credentials in a bundle applied only to one private channel are effectively nonexistent for sessions in other channels. Applied to a workspace or to all of Slack, the identical bundle serves every channel beneath that scope.